Private reasoning counts against the same bounded output allowance as the visible message, and that allowance is "far smaller than a hard problem deserves," says the `/math-proof:solo` skill in Anthropic's math-proof plugin for Claude Code. A message that does nothing but reason is cut off, and whatever was not written down should be considered gone. Since only written work is sure to reach the following message, the skill has Claude keep a notes file, `notes.md`.